**`clear_tool_uses_20250919` and async calls**

`clear_tool_uses_20250919` is the context editing edit that clears tool results in the Claude Messages API. Context editing is supported with async tools, whose calls can keep running and accept results later, but this edit treats async calls differently from ordinary ones. It leaves every async call and all of its results in place. The exemption doesn't lapse on completion: the call and its results remain even after the call has ended.